**The /doctor command in the PayPal plugin for Claude**

`/doctor` is a slash command in the PayPal plugin for Claude that diagnoses PayPal integration issues. It scans three things: the user's codebase, the environment and the API usage patterns. After the scan, it offers targeted fixes.

```
/doctor
```

The command is one of five that the plugin includes, the others being `/explain-error`, `/sandbox`, `/setup` and `/test-accounts`.